The `content` of a refused Claude API response holds only the model's output when its fallback credit token (beta) can continue the response. The explanation is in `stop_details.explanation`. Make three changes, in order, before sending `content` back on the retry:

1. Leave out each client `tool_use` block that has no `tool_result`.
2. Leave out a `fallback` block from an earlier server-side fallback, or keep it in place by sending a `server-side-fallback` beta, which the block needs.
3. Strip trailing whitespace from the last block if it is `text`.